Seven placeholders cover the kinds of tools listed as connectors for one plugin: `~~chat` for chat, `~~email` for email, `~~cloud storage` for cloud storage, `~~knowledge base` for a knowledge base, `~~project tracker` for a project tracker, `~~CRM` for CRM and `~~office suite` for an office suite. Each refers to whichever tool the user connects in that category, and together they make up the connector categories of Enterprise Search, a plugin in the anthropics/knowledge-work-plugins repository.